**What solidified Slack's choice of AI partner**

Every Slack customer has security and data protection needs, large enterprises especially, and Slack's AI solution has to meet them. Anthropic's Slack case study calls these needs "paramount." That requirement shaped the relationship between the two companies: the case study says the factor that solidified the partnership was Anthropic's commitment to safety and compliance.